Whether your Google Cloud KMS key ends up tied to a workspace or to a whole organization depends on the Claude product you use. In the Claude Console for Claude Platform, adding the key to the **Encryption keys** list is only the first part, because a separate and permanent step attaches it to the workspace you choose. In Claude Enterprise the permanent act of adding the key covers the full organization, and there is room for only one. Both arrangements belong to the feature called customer-managed encryption keys (CMEK).